**I always assumed a successful Messages API call meant I had the full answer. A colleague says that's wrong. Is it?**

Your colleague is right. A successful response can still be truncated. When `stop_reason` is `"max_tokens"`, Claude reached the `max_tokens` limit in your request and the output stops there. Check the field before treating the text as finished. With the Python SDK:

```python
client = anthropic.Anthropic()
response = client.messages.create(
    model="claude-opus-5-6",
    max_tokens=10,
    messages=[{"role": "user", "content": "Explain quantum physics"}],
)

if response.stop_reason == "max_tokens":
    print("Response was cut off at token limit")
```

From there, raise `max_tokens` or make another request to continue the response. If the request enables Resumable Messages (beta), where one turn can span several requests, use that feature's steps for a `max_tokens` stop instead.